**Q: Do I have to design a schema or name the memory files before my agent can save anything?**

You don't. When an agent in Claude Managed Agents saves memories to an attached memory store (public beta), Claude can choose the filename and structure on its own.

In the Claude Cookbook example of April 24, 2026, whose Python code defaults to `claude-sonnet-4-6`, the store started empty. The agent created a Markdown file, `/preferences.md`, organized by topic under the headings Sizes, Style, Budget, Materials, Favorite Brands and Other Notes. Part of it read:

```markdown
## Sizes
- Tops/Jackets: Medium

## Budget
- Usually under $200
```

The name is typically something like `/preferences.md`, but since Claude picks it, check the store's listing for the actual path.